"Cowork requires QEMU" appears in the beta Claude desktop app on Linux when the QEMU and UEFI firmware packages for Cowork's virtual machine were not installed. Two situations lead there: a minimal system image that ignores recommended packages, and an install run with the `--no-install-recommends` flag. The message comes with the `apt install` command that adds what is missing. A default `apt install claude-desktop` avoids the problem, since it brings those packages along as recommendations.